MCP elicitation is a feature that lets a Model Context Protocol (MCP) server pause a call to ask the user for input through a form or a link. Anthropic announced in the Claude changelog, under the heading "MCP elicitation is now generally available," that the feature had reached general availability in Claude and Claude Code. That status covered the Pro, Max, and Ultra plans, and it applied with MCP servers that support elicitation.